Unify, a plugin in the Claude marketplace for outbound sales prospecting, also answers questions about performance. After building lists and drafting sequences with it, a user can ask Claude what is working. The plugin's listing names three things to ask about: reply rates by sequence, the activity of reps (sales representatives), and conversion.